`tres-export-3rd-party-contacts` is a skill in the TRES Finance plugin for Claude Code that exports unidentified counterparties. It pulls unidentified external addresses from `accountTxsSummary`, removes duplicates and sorts the addresses by activity. The output is an XLSX workbook with two tabs, an import-ready Contacts tab and an Address details tab, intended for labeling and then re-importing into TRES.